To keep stale results out of an earnings update, the release being analyzed should date from the last 1-3 months, not from 6+ months ago, and no outdated information may appear in the report. Claude is instructed to confirm that every data point belongs to the latest quarter by searching actively for current earnings data instead of depending on its knowledge cutoff. These requirements sit in the timeliness checklist of the earnings-analysis skill, found in the anthropics/financial-services GitHub repository published by Anthropic.